Shipping and running production-grade AI agents across an entire app stack is the purpose that one Claude Marketplace listing gives for its product, Datadog Agent Observability. Another partner listing in the marketplace invites customers to "Build your AI software factory" on a platform that it says demanding engineering organizations trust. That product is Grok Build.